**`limit` on List Tunnel Certificates**

`limit` is an optional numeric query parameter of List Tunnel Certificates, a deprecated beta endpoint of Anthropic's Admin API. It sets the maximum number of an MCP tunnel's certificates to return. The default is 20, the minimum is 1 and the maximum is 1000.

```
GET /v1/organizations/tunnels/{tunnel_id}/certificates?limit=50
```

`/v1/tunnels` on the Claude API supersedes this endpoint, which will be removed after a migration window.